**Running Claude Security scans in CI through a model gateway**

An organization that sends model traffic through a gateway can run CI vulnerability scans that way too. Create one secret containing a key limited to model requests, for instance `MODEL_GATEWAY_KEY`. Check that the gateway satisfies Claude Code's requirements and that it routes the aliases along with the models named for cloud-provider setup. In the workflow step that uses the Claude Security action, `anthropics/claude-plugins-official/plugins/claude-security`, the https address goes in `model_base_url` and the secret goes in `model_auth_token`:

```yaml
        with:
          model_base_url: https://{your-gateway}
          model_auth_token: ${{ secrets.MODEL_GATEWAY_KEY }}
```